**`client.beta.organization.claude_tag` in the Python SDK**

`client.beta.organization.claude_tag` is the Python SDK namespace that holds the Claude Tag API's methods, including `slack_channels.retrieve` for reading a Slack channel's settings and `bundles.targets.list` for listing where a Bundle (a named set of access) is attached. The feature is in beta, and its beta header is `experimental-claude-tag-2026-10-21`. Organizations other than Claude Enterprise organizations can't use it.

```python
import anthropic

client = anthropic.Anthropic()

targets = client.beta.organization.claude_tag.bundles.targets.list(
    "capp_011CZkZjLP1cWxj5EtMmdgbq"
)
```